# Choosing a skill in the Baton plugin

Baton, the plugin that gives Claude Code persistent memory for long-running work, includes five skills: baton-task, baton-plan, baton-inventory, baton-key and baton-doctor. This guide matches four of them to the situations they address. The fifth, baton-doctor, is for checking that Baton's hooks run.

**Has a conversation turned into a task or a decision?** That is the case for baton-task. It directs Claude to form the task before doing any research or taking action on it, to read back what has already been done and decided, and to write down the goal and a checkable criterion.

**Is the task large, or does it run in several directions?** Start it with baton-plan. The goal is set first. Claude then runs up to two parallel research rounds from several angles, and while building the plan it keeps facts that have sources separate from questions that remain open.

**Was Baton just installed, or is someone looking for where past work lives?** The baton-inventory skill fits both cases. After installation it is meant to be used once. It takes the work already on the machine, maps it into Baton task folders, sorts it into categories and reconstructs the logbooks that those folders hold.

**Do Baton's review tools need a key?** For baton_review, baton_sift and baton_corpus, the baton-key skill guides the user through obtaining an OpenRouter key and storing it. The key stays out of the conversation the whole time.